**Q: What exactly gets checked when plugin-dev's schema validator looks at my hooks config?**

`validate-hook-schema.sh`, from the hook-development skill of the plugin-dev toolkit for Claude Code plugins, makes seven checks on a `hooks.json` file. It confirms that the JSON syntax is valid and that required fields are present. It checks that the hook event names are valid and that each hook has a proper type, meaning command or prompt. It looks at whether timeout values fall in valid ranges, detects hardcoded paths, and checks prompt hook event compatibility. To run all of these against a plugin's configuration:

```bash
./validate-hook-schema.sh path/to/hooks.json
```